A language-school platform runs a dozen tutors on Claude Managed Agents, and its developer has been cramming everything into each tutor's instructions: teaching rules, a note on what the tutor is for, even the owning team's name. The agent object, which is the stored configuration behind each session, has three separate optional fields for this. `system` is a string holding the system prompt. `description` is a string describing the agent. `metadata` is an object of arbitrary key-value pairs, which suits labels such as team or language. Her tidied body for `POST /v1/agents` reads:

```json
{
  "name": "Spanish tutor",
  "model": "claude-opus-5-6",
  "system": "Tutor beginners in Spanish with short exercises.",
  "description": "Beginner-level Spanish conversation tutor",
  "metadata": {"team": "curriculum", "language": "es"}
}
```

The keys inside `metadata` are her own choice, and any of the three fields can be left out.